No 400 error came back, so the sample tool inputs must be fine: that inference is unsafe with the Claude API. A 400 is the usual response to a sample that breaks the tool's schema, yet the API sometimes omits that validation, for example when the schema uses a `pattern`. Claude then sees the faulty sample. The remedy is for developers to run their own validation of every `input_examples` entry against the tool's `input_schema`.